`research-start`, a skill in Anthropic's legal-clinic plugin, covers the case in which none of the clinic's seed documents (the files uploaded by the supervising attorney) match the student's legal issue. Claude is told to say so plainly, with the wording "No clinic seed documents match this issue — proceeding straight to primary sources". The skill adds a direct prohibition: "Don't fabricate a match."